The production considerations for the Simple Chat App, a Claude Agent SDK demo, number four. Isolating the Agent SDK moves it into a separate container or service. Persistent storage replaces the in-memory `ChatStore` with a database. Transcript syncing persists and restores the SDK's conversation transcripts so that Agent Sessions last across server restarts. Authentication adds user authentication and authorization. They apply because the app is an example for demonstration purposes.